A database administrator relied on her Claude Code mod to stop a table-dropping script. One day a bug in the mod's code raised an error, and the script went ahead to the ordinary approval step as though the mod weren't installed.

That is how Claude Code treats a failing guard. If a `tool.call` hook, the handler that runs when a tool is about to be used, throws or times out, Claude Code skips it and the command proceeds exactly as it would without the mod.

To refuse the command in those cases, she chains a `.catch` handler onto the registration that `on` returns. This handler is a different thing from a `catch` block written inside the hook function. A `try`/`catch` in the hook's body, such as one wrapped around a question to the user, does not take the place of the `.catch` handler on the registration.